Thinking blocks hold a Claude model's reasoning within a conversation, and Claude Opus 5.6 can read those written by three models whose blocks Claude Opus 5.5 can't read: Claude Sonnet 5.6, Claude Fable 5.2, and Claude Mythos 5.2. As a result, a conversation moved to Claude Opus 5.6 from any of the three keeps its reasoning. A conversation arriving from Claude Opus 5.5 keeps its reasoning too.